**Design note: provisioning a coding assistant on Claude Managed Agents from Go**

*Context.* This service must create its Managed Agents resources programmatically, so it calls the beta namespace of the Anthropic Go SDK. Without that requirement, version-controlled files synced with `ant apply` would be the recommended route.

*Setup step.* A setup program, kept apart from request handling, creates the agent with `client.Beta.Agents.New` and saves its ID. It also creates the cloud environment, given a `client` and a `ctx`:

```go
environment, err := client.Beta.Environments.New(ctx, anthropic.BetaEnvironmentNewParams{
    Name: "my-dev-env",
    Config: anthropic.BetaEnvironmentNewParamsConfigUnion{
        OfCloud: &anthropic.BetaCloudConfigParams{
            Networking: anthropic.BetaCloudConfigParamsNetworkingUnion{
                OfLimited: &anthropic.BetaLimitedNetworkParams{
                    AllowPackageManagers: anthropic.Bool(true),
                    AllowMCPServers:      anthropic.Bool(true),
                },
            },
        },
    },
})
if err != nil {
    panic(err)
}
```

The call yields two values, the environment and an error. `environment.ID` looks like `env_...`.

*Networking.* The assistant installs dependencies and uses MCP servers. The design chooses limited networking through `OfLimited` and turns on `AllowPackageManagers` and `AllowMCPServers` in `BetaLimitedNetworkParams`. That setting sits in the `Networking` field of `BetaCloudConfigParams`.

*Per-session variation.* Some runs call for a different system prompt. Creating another agent during a request would put a setup call in the request path, so the design avoids it. Those runs use the `agent_with_overrides` form of the session's `agent` field, which can replace the model, system prompt or tools for one session only. All other runs pass the saved agent ID to `client.Beta.Sessions.New` with no overrides.